**Fewer resources means less to maintain, right? I planned one Anthropic federation rule for all our Google Cloud deployments, test and live alike.**

Create a separate rule for each environment instead, such as one for production and one for staging. A federation rule is the part of Workload Identity Federation that lets a Google Cloud workload exchange its Google-signed identity token for a short-lived Claude API access token. With one rule per environment, you can revoke staging's rule and leave production's untouched, or the reverse.

This doesn't multiply issuers: a single federation issuer for `https://accounts.google.com` covers every Google Cloud surface, and rules differentiate the workloads. Scope each rule narrowly, with an exact `claims.sub`, a `claims.email` and a pinned `audience`.